To give one Claude Code subagent dedicated search tools on macOS, Linux, or WSL, where Glob and Grep are missing from the default set, two conditions have to hold: the subagent names the tools it needs, and it does not include `Bash`. Only that subagent receives them, unless it is launched as the main session agent with `--agent` or the `agent` setting, in which case the entire session gets the listed tools. Both conditions are expressed in the subagent's `tools` field.